The Override Rules in the Prior Authorization Decision Rubric, part of the Prior Authorization Review Skill in Anthropic's anthropics/healthcare GitHub repository, let users change a recommendation in the part of the skill called Subskill 2. Four overrides are listed as allowed, each with a condition:

- PENDING to APPROVE, if sufficient documentation was received
- PENDING to DENY, with clinical justification
- APPROVE to DENY, which requires justification
- APPROVE to PENDING, which requires justification

The rules are kept in the skill's `references/rubric.md` file.